# Decision guide: which Claude Enterprise view answers which spend question

This guide is for Owners and Primary Owners of a Claude Enterprise organization on usage-based billing who are reviewing spend controls.

**If you want to know who carries the spend,** use two views together. Spend concentration is in the Analytics dashboard. The Usage page, under Organization settings, puts each member's month-to-date spend beside their spend limit status. The pair reveals whether spend is even or rests on a smaller number of members, and identifies those members.

**If you want to know what the money goes toward,** choose between the shape of the work and your members' own words, or use both.

- Smart reports, which Claude writes from a sample of a team's sessions, break out workstreams and types of output and attach spend to each at list price. They are off by default. Do not use them to evaluate an individual's performance or to make employment decisions, because they aren't designed for that.
- Surveys are short questions that members answer inside Claude about what they use it for and what it's worth to them.

**If you want to know whether limits are getting in the way,** return to the Usage page. "Blocked by a spend limit" covers members blocked at this moment, members close to their limit, and member-days lost this month. Time at limit appears for everyone and for your top 10% by spend, which helps separate limits working as intended from limits that leave highly engaged members short of headroom.

**If you are ready to act,** there are two kinds of controls. Spend limits determine how much can be spent and by whom, and can be set by group. Model settings shape how many tokens a task consumes along the way, and can be set by custom role.